**ImportError on `BetaComputerKeyInput` from `anthropic.tools.computer`. Which module holds what?**

A Python driver for the Claude computer toolset (beta) imports from two modules. The base class, the call context, and the result types are in `anthropic.tools.computer`. Input types, `BetaComputerKeyInput` among them, are in `anthropic.types.beta`:

```python
from anthropic.tools.computer import (
    BetaAbstractComputerToolset20260801,
    BetaComputerCursorPositionResult,
    BetaScreenshotResult,
    BetaToolsetCallContext,
)
from anthropic.types.beta import (
    BetaComputerCursorPositionInput,
    BetaComputerKeyInput,
    BetaComputerLeftClickInput,
    BetaComputerScreenshotInput,
    BetaComputerTypeInput,
)
```

Every tool method on your subclass has the shape `(self, context: BetaToolsetCallContext, input)`, where `input` takes that tool's input type. The `key` method, for instance, is declared as `def key(self, context: BetaToolsetCallContext, input: BetaComputerKeyInput) -> None`.